**The `init` message is not always first (Claude Agent SDK)**

The `SystemMessage` with subtype `"init"` delivers the session metadata for a Claude Agent SDK run. Despite its name, it does not always open the message stream. When a `SessionStart` or `Setup` hook runs during session startup, the SDK yields that hook's lifecycle messages ahead of `init`. Python or TypeScript code that needs the session metadata should therefore identify the message by its type and its `"init"` subtype, not by its position in the stream.